**Decision guide: what to change when Claude summaries score poorly**

After an evaluation with Promptfoo (an open source LLM evaluation toolkit), the Claude Cookbook guide "Summarization with Claude", published August 7, 2024, treats improvement as an iterative process. Its recommendations map to different situations.

**One check keeps failing.** Analyze the results before touching the prompt, because the test may be at fault. The guide's `contains` eval failed frequently, probably because certain documents never held the information that the XML tags called for. An eval like that needs refining before it can measure performance accurately.

**Summaries have a specific flaw.** Refine the prompt to target that issue, for example conciseness or completeness. Multi-shot prompting, which places example summaries in the prompt, was a strong first attempt in the guide, and it recommends pairing those examples with the advanced summarization techniques.

**The inputs are long documents.** Try different chunking strategies, meaning different ways of dividing the text into pieces.

**You want to adjust the request itself.** Tune `max_tokens`. Current Claude models do not support sampling parameters such as `temperature`, so they are not available as a lever. One of the guide's Python calls shows where the value is set:

```python
response = client.messages.create(
    model="claude-sonnet-5-5",
    max_tokens=8192,
    messages=[{"role": "user", "content": prompt}],
)
```

**The generated text still needs work.** Add post-processing steps, which run after Claude returns the summary, to raise its quality.